**A fivefold jump at 100,000 tokens**

A cost estimate built on the advertised starting rates will come out far too low if prompts exceed 100,000 tokens. Past that length, input goes from $0.10 to $0.50 per million tokens and output from $0.50 to $2.50, with cache writes and cache reads also multiplied by five. This two-tier pricing, keyed to prompt length, belongs to Claude Haiku 5.5 (`claude-haiku-5-5`).